# A Go classifier for PAR and token endpoint failures

Claude Platform OAuth (beta) normally reports failures from the pushed authorization request (PAR) endpoint and the token endpoint as JSON with `error` and `error_description`. Four situations break that pattern: rate limiting, an outage, an unknown `grant_type`, and a parameter that's too long. Those responses use another format and might not be JSON. The first question for any handler is therefore whether the body contains a string `error`. Without one, the HTTP status decides.

```go
func classify(status int, body []byte, isRefresh bool) string {
	var parsed map[string]any
	if json.Unmarshal(body, &parsed) == nil {
		if code, ok := parsed["error"].(string); ok {
			return "oauth:" + code
		}
	}
	switch {
	case isRefresh:
		return "refresh-failure-procedure"
	case status == 501:
		return "stop"
	case status == 429 || (status >= 500 && status <= 599):
		return "retry"
	default:
		return "fix-request"
	}
}
```

Case order matters, because the first match wins. A refresh comes first: whatever its status, it follows the separate procedure for failed refreshes. `501` must precede the `5xx` range, since it means that Anthropic has turned the endpoint off and a retry is wrong. Anything outside `429` and `5xx` counts as a fault in the request.

For `"retry"`, the caller backs off and waits no less than the time given in any `retry-after` header. Write that loop yourself, because an HTTP client's built-in retries might not fire for these responses.

The string check carries over to the revocation endpoint, but the switch doesn't, since revocation has its own status rules. Most of its refusals are HTTP 400 with a JSON `error` and `error_description`. Its status-only refusals might not be JSON, and when they are, `error` holds an object. An overlong parameter there yields a bare `400`: correct it and don't retry. A `501` there calls for contacting Anthropic support or your account team.